A customer success director at an accounting software company is about to present survey results to her board and wants to check the deck for errors of reasoning. The synthesize-research skill in Anthropic's product-management plugin lists five common survey analysis mistakes:

- Reporting averages without distributions.
- Ignoring non-response bias: people who did not respond may be systematically different.
- Over-interpreting small differences. The skill calls a 0.1 point change in the survey score NPS "noise, not signal."
- Treating Likert scales (agreement scales) as interval data with equal steps. The difference between "Strongly Agree" and "Agree" is not necessarily the same as between "Agree" and "Neutral."
- Confusing correlation with causation in cross-tabulations, tables that set one answer against another.

Her slide celebrating a 0.1 rise in NPS commits the third mistake, and her claim that webinars cause satisfaction, drawn from a cross-tabulation, commits the fifth.